Asking Claude a single question from Python, such as "What is quantum computing? Answer in one sentence", takes one call in the Anthropic Python SDK. The question is wrapped in a dictionary whose `role` is `"user"` and placed in a list, a length limit of 1000 tokens is set, and a model name is supplied, here `claude-haiku-4-5`. All three values are handed to `client.messages.create()` on an `Anthropic()` client.

```python
from anthropic import Anthropic

client = Anthropic()
model = "claude-haiku-4-5"

message = client.messages.create(model=model, max_tokens=1000, messages=[{"role": "user", "content": "What is quantum computing? Answer in one sentence"}])
```